After asking Claude Opus 4.5 to make a climbing gym's booking site feel livelier, a developer received small wiggles on many buttons and icons, and none of them left an impression. The project has a static HTML marketing page and a React booking app.

The motion guidance in Anthropic's sample `<frontend_aesthetics>` system prompt snippet covers both parts:

```text
- Motion: Use animations for effects and micro-interactions. Prioritize CSS-only
solutions for HTML. Use Motion library for React when available. Focus on high-impact
moments: one well-orchestrated page load with staggered reveals (animation-delay)
creates more delight than scattered micro-interactions.
```

With this in the system prompt, the instruction for the HTML page is to prefer CSS-only animation, and the instruction for the React app is to use the Motion library if it is available. It also directs effort toward one carefully sequenced page load, in which `animation-delay` staggers the reveals, over many disconnected small effects.